Two engineers at a recipe-publishing company disagree. Marta has tuned a prompt that asks Claude to mark which cookbook passage supports each cooking tip, and she believes that her careful wording is as good as anything built in. Jun wants evidence before he rewrites the integration.

The Claude API has a citations feature, in which Claude returns structured references to the documents supplied in a request. The Claude Cookbook's Citations notebook, published by Anthropic on March 14, 2024, reported that in testing this feature generated citations with higher recall and precision than prompt-based techniques. Recall concerns how many of the relevant passages get cited, and precision concerns how many of the cited passages are correct. The notebook gave no figures for either measure.

To compare for themselves, they can send the same passages as `document` blocks with `"citations": {"enabled": True}`. The notebook's Python examples use `claude-sonnet-5-5`.